Settings in the Zoom Windows Meeting SDK are divided among seven leaf interfaces called setting contexts, as shown in the singleton hierarchy guide of the partner-built Zoom plugin (Anthropic's knowledge-work-plugins repository). Audio and video have `IAudioSettingContext` and `IVideoSettingContext`. Recording and sharing have `IRecordingSettingContext` and `IShareSettingContext`. The set is completed by `IWallpaperSettingContext`, `IStatisticSettingContext` and `IGeneralSettingContext`. A developer reaches any of the seven from the service named `ISettingService`.